**Anthropic TypeScript SDK 0.119.0**

Release 0.119.0 of the Anthropic TypeScript SDK, dated 2026-08-19, did two things. First, it marked the Files API and the Skills API as generally available (GA). Second, it added two toolsets, one for computer use and one for browser use. Version 0.120.0 carried the same date but was a separate release, concerned with Managed Agents web search config and self-hosted sandbox memory.